`/schedule` in Claude Code takes a natural-language description of the cloud job you want. You state how often it runs, what it does and where it reports. This example sets up a daily docs update and posts the result through the Slack MCP server, which connects Claude to Slack. Scheduled cloud jobs are off by default and may be disabled by your organization's policy.

```
/schedule a daily job that looks at all PRs shipped since yesterday and updates our docs based on the changes. Use the Slack MCP to message #docs-update with the changes
```